On a new laptop with only a recent Java installed, a platform engineer runs the tests for Anthropic's Java client library and notices that two compatibility checks were skipped. He worries that a breakage could slip through unnoticed.

Those are the Java 8 and Kotlin checks in the `anthropic-java-ecosystem-test` module of the anthropics/anthropic-sdk-java repository, which verifies that the SDK still works for downstream consumers. They select a JDK 8 (Java Development Kit 8) via Gradle toolchains. Locally they are skipped if no JDK 8 is installed, so `./gradlew test` still works without one. Installing any JDK 8, for example Temurin 8, lets him run them on the laptop. Continuous integration (CI) is stricter: it always provisions a JDK 8 and fails if it is missing, so the checks can never be silently skipped there.